The Admin API can be used on Claude Platform to set up a customer-managed encryption key (CMEK). A CMEK is a key that an organization creates in its own AWS KMS, Google Cloud KMS, or Azure Key Vault and that Anthropic uses to encrypt certain data at rest. Two steps are available through the Admin API: adding the encryption key and attaching it.